Two cofounders of a wedding-planning app each pay for their own Claude Max subscription. Their seating-chart assistant calls the Claude API from one shared Claude Console organization, and they plan to point both subscriptions' monthly credits at it to get $200 USD in one place.

That arrangement isn't possible. The link between a Claude Max, Ultra, or Team plan and a Console organization is one to one: a plan links to a single organization, and an organization can receive credits from a single plan. Only one of their Max plans can fund the shared organization, at $100 USD a month. The other plan would have to link to a different organization.

They should settle this before either of them links. Users can't switch the linked organization themselves; a later change requires contacting support. Each cofounder should choose the organization they intend to build in.